**Stop in Claude Code on the web**

Stop, used in one of your own cloud sessions in Claude Code on the web, ends only the reply that Claude is currently giving. This narrower scope came with Claude Code 2.1.359 on January 5, 2027. Background agents in the session are not halted by Stop. They keep running, and you can stop them separately.